# How to Set Up a Weekly AI Policy Sweep with ai-governance-legal

These steps prepare the policy-monitor skill, part of the ai-governance-legal plugin in Anthropic's claude-for-legal repository, to check saved outputs against a company's AI policy every week.

**1. Check the config file.** The skill loads its state from `~/.claude/plugins/config/claude-for-legal/ai-governance-legal/CLAUDE.md` and reads three sections there:

- `## AI policy commitments` holds commitments extracted from the published policy.
- `## Use case registry` lists approved, conditional and never use cases.
- `## Outputs` records the outputs folder path, the AI policy document location and the last sweep date.

**2. Configure the outputs folder.** If `## Outputs` still contains `[PLACEHOLDER]`, the crawl sweep is not yet enabled. Run `/ai-governance-legal:cold-start-interview` and provide the outputs folder path. Until then, only a direct-query check against the current AI policy is available.

**3. Run the command in sweep mode.** Leave off the argument or pass `--sweep`:

```
/ai-governance-legal:policy-monitor
```

A run triggered by a schedule also uses sweep mode. Supplying a description of a proposed AI practice as the argument switches the skill to direct query mode instead.

**4. Expect a wider first run.** When no `Last policy sweep` date is recorded, the skill scans all files and notes "First sweep — scanning all outputs." Later sweeps cover only output files dated after the recorded date. A sweep that finds no new files reports that the AI policy appears current with recent practice and gives the next scheduled sweep date.

**5. Arrange the weekly cadence yourself.** Set a recurring reminder in your own scheduler to run the command weekly. Scheduled execution requires a scheduled-tasks integration, and the ai-governance-legal plugin does not bundle one.